Telling a user-created Claude Code session from one started by your organization's service identity comes down to a prefix: `user:<id>` marks an Anthropic user, while `agent:` marks the service identity. Missing identity claims are not the test to use, and an email address is present only if the creating surface recorded it. Both values sit in the `act` claim of the JWT in `CLAUDE_CODE_SESSION_ACCESS_TOKEN`, with the subject in `act.sub` and the address in `act.email`. Sessions receive this token in self-hosted environments, a public beta for Team and Enterprise plans.